The maintainer of a stargazing guide app keeps a wiki table of each Claude Platform capability the app uses, with columns copied from a template: endpoint, zero data retention status, HIPAA status. She has just made Claude reuse the app's long sky-chart instructions between requests and needs to fill in the new row.

The capability is prompt caching, which lets the API resume from a prompt prefix it has already processed. Its row reads as follows. The applicable endpoint is `/v1/messages`. For zero data retention (ZDR), the status is eligible, with restrictions that apply to Covered Models, so that qualifier belongs in the cell. For HIPAA readiness, the status is eligible. ZDR eligibility holds for both ways of enabling the feature: automatic caching with a top-level `cache_control` field, and explicit `cache_control` breakpoints on content blocks.